Hannah, a novelist, keeps several draft folders with similar names and renamed one of them this morning. Later, while Claude works in a cloud session that uses that folder, Claude Desktop on her Mac (macOS 14 or later) shows a dialog with two locations, and she isn't sure which is which.

This is the prompt that asks whether to keep a renamed or moved folder connected. The order is fixed: the folder's new location comes first, and its old location comes second. Hannah should read both before answering, confirming that the second is the folder she connected and the first is where she put it.

If both match, **Keep connected** lets Claude read and modify files at the new location in that session. If she doesn't recognize the change and didn't ask Claude to make it, **Not now** is the right answer.